**Q: A colleague told me Harmonic in Claude can get at our team's network as well as general company data. Is she right?**

She is right. The Harmonic listing in the Claude marketplace says users can access their team's network mapping. Two of its tools are named for the team network: `list_people_in_team_network` for people and `list_companies_in_team_network` for companies. A third tool, `get_company_user_connections`, is named for connections between a company and users. The listing also names network connections as one of the things included in Harmonic's detailed company profiles, together with funding, location and founders.